File mode `0600` on a TLS key stops the proxy of a Claude Platform MCP tunnel (research preview) from running, since its container does not run as root and is denied access to the key. Running `chmod 644 data/tls.key` is the remedy. You can recognize this failure by the message that the proxy exits with: `open /data/tls.key: permission denied`.